**We're planning a new ClickHouse system and still arguing over how to ingest and model the data. Nothing exists to review yet. Which part of the ClickHouse Best Practices plugin applies?**

That stage belongs to the `clickhouse-architecture-advisor` skill, one of the skills included in the ClickHouse Best Practices plugin for Claude. Its description opens with "MUST USE" and gives three situations: designing ClickHouse architectures, selecting between ingestion or modeling patterns, and translating best practices into system designs for a specific workload. Your debate about ingestion and modeling is the second of those. The skill is described as a complement to `clickhouse-best-practices`, the skill in the same plugin that is meant for reviewing ClickHouse schemas, queries or configurations.